A furniture retailer's developer removed the inventory tools from the marketing channel in Slack, and the request succeeded. Yet Claude can still use those tools in that channel the next day.

One likely cause is a second attachment. In Claude Tag, access comes from a Bundle, a named set of connectors, repositories, plugins, credentials and domains. Each attachment of a Bundle to a channel or workspace is a Bundle target. Detaching through the Claude Tag API (beta, for Claude Enterprise organizations only) removes exactly one target. Claude retains the Bundle's access through any other attachment that applies, for example one on the workspace that contains the channel. A workspace attachment reaches that workspace's channels, public and private.

The developer should look up where the Bundle is attached and check for a workspace target. Detaching that one is a separate request.